Deciding who manages a Claude offering on Google Cloud has no effect on whether answers can carry references to document passages. The Messages API provides those references, known as citations, for all models under either arrangement. The two platforms are named Claude Models on Google Cloud (Anthropic managed) and Claude Models on Google Cloud (Google managed), and they share the same citations entry as the first-party Claude API.